**Signing in to a plugin's MCP server when Code is turned off**

*We have Code switched off in Claude Desktop on 3P. Can people still log in to a plugin's remote MCP server, and will their scheduled tasks then just run with it?*

They can sign in, since the sign-in outside Code works where Code is turned off. The user opens **Plugins**, selects the plugin, finds the server under **Connectors**, clicks the row's button (for example **Check status**), and then clicks **Connect**. That covers tasks, chats, and scheduled tasks in the Claude tab on that device.

Signing in isn't tool approval, though. A scheduled task's run asks for approval of the server's tools, just as it does for other MCP tools that have no `toolPolicy` entry.